A startup founder with no law degree has answered the first setup questions about who he is and which tools he has. He wants to know where those answers end up and what they change.

In Anthropic's Commercial Counsel plugin (`commercial-legal`, in anthropics/claude-for-legal), the cold-start-interview skill has Claude record them after Part 0 in the plugin config, `~/.claude/plugins/config/claude-for-legal/commercial-legal/CLAUDE.md`. Two sections go immediately after `## Who we are`, giving this order:

```
## Who we are
## Who's using this
## Available integrations
```

Claude also updates `## Outputs` so that the work-product header, the label at the top of outputs, depends on the user's role. A lawyer gets "PRIVILEGED & CONFIDENTIAL — ATTORNEY WORK PRODUCT". A non-lawyer like him gets "RESEARCH NOTES — NOT LEGAL ADVICE".